The "Remove" button in a fitness-studio chain's admin page greys out a row as soon as it is clicked. A manager removed an old class-scheduling plugin that way, yet the next refresh brought it back. The log shows this call answered with `400 cmek_key_disabled`:

```
DELETE /v1/organizations/plugins/{plugin_id}
```

That Plugins API response means the plugin was not deleted. The plugin lives in the library marketplace, the marketplace that the organization's first upload creates. Deleting a plugin there first requires withdrawing its skills from claude.ai, and that step needs the organization's customer-managed encryption key, which was unavailable.

The developer should change the page so that the row stays active on this error and tells the manager that the plugin still exists. The same delete can be sent again after the key is restored, which clears the failure. During the outage the request can also return `503`.